**I've hunted through the Inference hooks settings for a place to pick which Purview labels to block. Where is it?**

That decision lives in your own AI security server. Microsoft Purview sensitivity label checks belong to the **Turn on file checks (beta)** step of Inference hooks setup, which Claude Enterprise organizations follow. When you write your rules for the file frame, the message that describes a covered upload, add one that reads `file.sensitivity_labels.type` in each frame. It holds `found`, `unreadable`, `not_applicable` or `not_checked`.

Whether each answer leads to allow or deny is your organization's policy, and the rule must cover `not_checked` and `unreadable`. Update the server before you turn on **Check files**, since a server that allows unknown frame types allows every file.